Anthropic Human Review, in which approved Anthropic reviewers can examine what automated safety monitoring finds, is set per workspace by an Organization Admin on the Data retention page (platform.claude.com/data-controls/retention). A change can need up to 2 hours to apply. Two platforms differ: on Claude Models on Google Cloud (Anthropic managed) and on Claude Platform on AWS, Enterprise Frontier Safeguards is the only way to turn the review off.